`with MyBrowser(backend, url_policy=url_policy) as browser:` opens a complete Python run of a custom driver for Claude's beta browser toolset. `MyBrowser` is your driver class, `backend` your browser wrapper, and `url_policy` your check on `navigate` URLs. Inside the block, the tool runner runs the loop:

```python
client = Anthropic()
with MyBrowser(backend, url_policy=url_policy) as browser:
    runner = client.beta.messages.tool_runner(
        model="claude-opus-5-6",
        max_tokens=1024,
        tools=[browser],
        messages=[{"role": "user", "content": "Open example.com and tell me the page heading."}],
        stream=True,
        run_tools_eagerly=True,
    )
    for stream in runner:
        print(stream.get_final_message())
```

TypeScript uses `for await`, `await stream.finalMessage()`, and `await browser.close()` in `finally`.